Incidents and slow recovery are the risks that Anthropic's Engineering plugin attributes to deploying by hand, running without monitoring, and having no infrastructure as code (IaC). The plugin's `tech-debt` skill, whose purpose is to identify, categorize and prioritize technical debt, gathers those three examples into a single category. Within the skill's six-type table, that category is labeled infrastructure debt.